During a test week, a junior DevOps engineer at a travel startup registered several encryption keys with the company's Anthropic organization, one of them with a typo in its ARN. Her manager asks her to clean up, and she worries that removing the wrong entry could affect a workspace's encrypted data.

Each entry is an external key config, created through the Claude API's beta endpoint `POST /v1/organizations/external_keys`. Its `attachment.type` field separates the leftovers from the configs that matter. The encryption path uses only an `attached` config, one that a live or archived workspace uses to encrypt its data. An `unattached` config is inert and can be deleted.

She removes only the configs that show this value and leaves the attached ones alone, since existing encrypted data needs its config for decryption:

```json
"attachment": {
  "type": "unattached"
}
```